The bookkeeper at a ten-person translation agency is building a cash-flow calendar and needs to know when the company's Claude subscription is charged and what determines the amount. He had guessed that the bill arrives at the end of the month.

On a monthly Claude Team plan, the charge comes at the start. The organization is billed at the beginning of each billing cycle for the number of seats on the plan at that moment, a seat being a place on the plan that can be assigned to a member. He should therefore enter the payment on the first day of the cycle and base it on the seat count. Two things can add to it: adding members or upgrading seats is charged immediately at a prorated amount, and enabled usage credits may add charges for usage beyond seat limits.